A developer building a video-rendering assistant has a render job that takes many minutes. She wants Claude to keep chatting with the editor during that time, and she wonders whether this changes her security picture.

It does. Async tools on the Claude Messages API fit her goal: the application answers the slow call at once with a `tool_result` block whose `status` is `"running"`, then sends a second `tool_result` for the same call when the render finishes. The real result can therefore appear much later in the conversation than the call that asked for it. That distance raises the chance that prompt injection, meaning attacker-written text placed where Claude will read it, makes fake text look like the tool's result. She should enforce any risky step that depends on the render in her own code and treat all tool output as untrusted.